The page organization features of PDF Tools, a plugin in the Claude marketplace, restructure PDF documents. They merge multiple PDFs into one document and split a PDF either by exact page ranges or at regular intervals. They also rotate and reorder pages, or apply a full page plan in one pass. Among the plugin's listed tools are `merge_pdfs`, `split_pdf` and `rotate_pdf_pages`.